**Q: Before I install Automation Anywhere Code, I want to know what fires automatically during a session. Which hooks does it ship with, and when does each run?**

A: The Automation Anywhere Code plugin includes four hooks, each tied to a particular event. Its listing in the Claude marketplace gives them as follows:

- `PreToolUse` runs before a tool call.
- `SessionStart` runs when a session starts.
- `Stop` runs when Claude finishes responding.
- `UserPromptSubmit` runs when a prompt is submitted.

These hooks are listed in addition to the plugin's four skills, which are `build`, `explain`, `improve` and `onboarding`.